`workspace_uuid`, `transparency_log_leaf_index`, and `user_profile_id` are each present only under a condition on an `anthropic_access` event, the Access Transparency record in the Compliance API Activity Feed. The first requires that the access was scoped to a workspace. The second requires that the event has a leaf in the organization's transparency log (beta), a signed, append-only record of events. The third, a tagged ID of the form `uprof_...`, requires that the content was created under a user profile.